A customized `/start` skill in Claude Cowork, adapted from the Productivity plugin's version, carries its owner's skip list, prep tiers and agenda format. It can be shared with teammates. Direct reports and an executive assistant who use it produce briefings in the same shape, and anyone covering for the owner walks into Monday with the same context the owner would have.